A platform engineer maintains a troubleshooting wiki and gets two screenshots of `claude --teleport` failing. Both users have `ANTHROPIC_API_KEY` set. One screenshot says to contact the organization admin. The other reads:

```text
Cloud sessions are disabled by your organization's policy. This session is using ANTHROPIC_API_KEY, so Claude Code checked the policy for the organization that key belongs to. Cloud sessions use your claude.ai login.
```

Claude Code prints this longer form when you start, resume or message a cloud session from your shell, such as with `--cloud` or `--teleport`. Before v2.1.296, it printed `Contact your organization admin to enable them.` in this case too. Her wiki should therefore ask for the version: on an older one, the admin wording can hide that the key's organization was the one checked.